# Shape Invariants to Assert Before Hashing a Leaf (Python)

A wrong hash says nothing about which rule was broken. Assertions on the dictionary you are about to canonicalize locate the mistake sooner. These cover leaf versions `0x01` and `0x02` of the Access Transparency transparency log (beta), which Anthropic serves through the Compliance API. `event` is the Activity Feed event and `leaf` is your rebuilt dictionary.

```python
REQUIRED = {
    "accessed_at", "accessor_department", "actor", "created_at", "id",
    "organization_id", "organization_uuid", "reason_code",
    "resource_details", "type", "workspace_id",
}

def check_shape(event, leaf):
    upid = event.get("user_profile_id")
    if upid is None:
        assert set(leaf) == REQUIRED
    elif isinstance(upid, str):
        assert set(leaf) == REQUIRED | {"user_profile_id"}
        assert leaf["user_profile_id"] == upid
    else:
        raise ValueError("reject served event")

    if event.get("actor") is not None:
        assert set(leaf["actor"]) == {"type", "email_address"}
        assert leaf["actor"]["email_address"] is None
    if event.get("resource_details") is not None:
        assert set(leaf["resource_details"]) == {"type", "id", "parent"}
        assert leaf["resource_details"]["parent"] is None
```

**The required set never shrinks.** All 11 keys are present even when the event omits one or serves `null`; such a key holds `null`. A served `""` stays `""`.

**The optional key has three branches.** `user_profile_id`, which exists only in version `0x02`, enters as whatever string was served. The test is `isinstance` and not truthiness, because an empty string counts. Omitted or `null` means the key is absent, so a leaf never shows it as `null`. A number, boolean, array, or object means the event is rejected.

**Nested objects have exact key sets.** `actor.email_address` and `resource_details.parent` appear whenever their parent object does, always as `null`, even if the feed did not send them.